**Why an MCP App view's host changes between conversations**

Open the same MCP App view in two Claude conversations and you may see two different subdomains of `claudemcpcontent.com` serving it. That subdomain is the sandbox host, and every connector's views load from their own. A new host per conversation is the behavior when nothing is configured. To let conversations use one shared host, set `ui.domain` on the view's `ui://` resource. Sharing is then possible rather than guaranteed, so design the app to cope with a conversation that doesn't get the shared host.